After her office updates Claude Code, an IT technician at an architecture studio wonders which protocol version the staff's claude.ai connectors now agree on when they connect. The studio's installs fetch no flags, and she would like a way to decline the new default if a connector misbehaves.

Connectors speak MCP, and the version is negotiated. Claude Code 2.1.295 changed claude.ai connectors to negotiate MCP protocol version 2026-07-28 by default on installs that fetch no flags. Her machines meet that condition, so they get the new default.

One setting opts out:

```
MCP_PROTOCOL_NEGOTIATION=legacy
```

She can leave it unset to accept version 2026-07-28, or set it as shown to opt out.